Helen is the Primary Owner of her company's Claude organization, so she's used to being able to change everything. One feature, though, stays off for the whole company. Granting it in roles makes no difference, and she can't change it in organization settings either.

A platform-level override could explain it. In a Claude Enterprise organization, this is the first of four levels that determine feature access, ahead of the organization-level setting, custom role permissions, and the user-level setting. Anthropic may force-enable or force-disable some features for an organization as part of its contract, and these overrides can't be changed in organization settings. Since the most restrictive level wins, a force-disabled feature stays unavailable whatever Helen's custom roles grant. The override comes from the contract, so more edits to roles won't unlock the feature.